Henrik's ski shop closes out its season in three weeks. He wants a few spare days of wax beyond the end date, and he also asks about reordering goggles from a supplier that needs five weeks to deliver.

The seasonality rules of the inventory-planner skill, in Anthropic's Small Business plugin, treat these requests differently. Orders are normally capped at the days left in a season the owner has dated. Carrying a few days of tail, meaning stock past the end date, is fine when the owner asks for it, but Claude must state it and not add it silently. Henrik's extra wax qualifies.

The goggles would arrive after the season ends. In that case Claude is told not to order at all, to say so plainly, and to put the item on the watch list for next season with the decide-by date already on it.